A product manager asks whether supervisors could read customer chat messages in Zoom Contact Center while the conversation is still going. The engineer scoping the feature needs a realistic answer before promising anything. Requests for in-progress chat messages or other live interaction internals are a common forum ask, according to the Contact Center reference in the Zoom plugin, a partner-built Claude plugin. Its advice has three parts. Distinguish near-real-time events from post-engagement reporting APIs. Set expectations early when an in-progress data surface is unavailable. Design workflows around the lifecycle events that are available and around finalized engagement data. The engineer sorts the manager's wishes into what events can deliver during an engagement and what reporting can deliver afterward, and says plainly at the outset if the live view is not available.